# Exercises: predict the result of a Managed Agents update

These problems concern Claude Managed Agents (beta, header `managed-agents-2026-04-01`), where an agent is a versioned configuration and `multiagent` is the block governing delegation to other agents. Some agent behavior differs on Amazon Bedrock. Code uses the Python SDK client `client`.

**Problem 1.** The stored block has type `multiagent_20261001`. What does this call change?

```python
client.beta.agents.update(
    agent.id,
    description=None,
    metadata={"team": None},
    multiagent={"type": "multiagent_20261001", "workflows": None},
)
```

*Answer:* The description is cleared, `team` is removed from `metadata`, and `workflows` returns to its default, which switches dynamic workflows on.

**Problem 2.** The same call runs against an agent whose stored block has type `coordinator`. What differs?

*Answer:* No merge takes place. If `coordinator` appears on either side, stored or sent, the update replaces the block as a whole and omitted settings take their defaults.

**Problem 3.** The call from Problem 1 is sent a second time with nothing changed in between. How many versions does the repeat create?

*Answer:* None. An update that yields no difference from the current version creates no new version, and the existing version comes back.

**Problem 4.** How do you remove the block altogether?

*Answer:* Send `"multiagent": null`. That is `multiagent=None` in Python, `multiagent: null` in TypeScript, `multiagent: nil` in Ruby and `Multiagent = null` in C#. Java uses `.multiagent(Optional.empty())` and Rust uses `.multiagent(Nullable::Null)`. Go takes `Multiagent: param.NullStruct[anthropic.BetaManagedAgentsMultiagentParamsUnion]()`, and PHP takes `requestOptions: ['extraBodyParams' => ['multiagent' => null]]`.